**Q: Odd edge case, but I'm curious: what does Claude Code do if our policy names an MCP server whose name is all punctuation?**

The sec-default mod then refuses every `tool.register` call from the `user` tier, the tier that holds the plugins a person installs. The mod guards an organization's server names by comparing them in folded form, with letter case and separators evened out. A server name with no letter or digit in it folds to nothing, and such a name cannot be told from any other. The refusal applies for as long as the organization's policy names that server.